A CloudFormation deploy with an edited `RoleDigest` can alter a stack belonging to a different bucket in Enterprise Frontier Safeguards (EFS, beta) storage on Amazon S3. The sign is a stack created before you first deployed for your bucket that nonetheless lists your bucket as its output. Stop running commands in that case and reach your Anthropic account team immediately. An older stack listing some other bucket should stay untouched while you run the Claude Console **Connect storage** dialog's command for yours. The output that separates these two cases is `BucketName`.